**Nobody on our side ever reads the reasons Claude writes when it flags a comment. Can I stop paying for that text?**

Yes. Take the `explanation` field out of the JSON format that your moderation prompt asks Claude to return, and output tokens go down. The format part of the prompt, inside a Python f-string, then looks like this:

```python
response_format = f"""Respond with ONLY a JSON object, using the format below:
{{
"violation": <Boolean field denoting whether the message should be moderated>,
"categories": [Comma-separated list of violated categories]
}}"""
```

Check one thing first. In Anthropic's moderation examples, `explanation` is what supplies feedback to users about why their message was flagged. If you plan to show posters a reason, you would be giving up that text.